Roughly one job in three ends with a step missing when a catering company's event-prep agent runs on Claude Haiku 4.5 in Claude Managed Agents. The team would like better completion while staying on a Haiku model, and Claude Haiku 5.5 is the upgrade to test.

On Anthropic's internal set of 79 scripted Managed Agents tasks, covering eight areas including memory, multiagent and long-context work, Claude Haiku 5.5 passed 91% to 93% of attempts in three runs on October 8 and 9, 2026. Claude Haiku 4.5 passed 63% in a run on October 8. An attempt passed only when the grader, Claude Sonnet 4.6, marked every line of the task's checklist as met, so the rates depend on that grader. The test itself answered every tool call. The caterer should run both models on its own jobs before switching.